A university developer, Tomás, is moving a course-meeting tool from his free test account to the school's Education account. He wants to know how much faster the tool can make everyday calls there.

The rate limiting guide in the Zoom plugin, part of Anthropic's knowledge-work-plugins repository, lists limits for the main Zoom REST API by request category and plan. Light requests are allowed at 4/sec and 6,000/day on Free, 30/sec on Pro and 80/sec on Business+. Medium requests are allowed at 2/sec and 2,000/day on Free, 20/sec on Pro and 60/sec on Business+.

Business+ is the guide's label for Business, Education, Enterprise and Partners accounts, so the school falls in that column. Tomás goes from 4 to 80 Light requests per second and from 2 to 60 Medium requests per second, an allowance shared by all users and apps on the account.